Halfway through a conversation with a bookkeeping assistant, a user supplies another spreadsheet. The session already exists, and the developer wants to hand it the new file. By analogy with other calls, he reaches for a `create` method on session resources in the Python SDK, which is the wrong name.

Claude Managed Agents (beta) calls this operation AddResource. A resource is something attached to a session, and this endpoint attaches two types to an existing one, `file` and `github_repository`:

```
POST /v1/sessions/{session_id}/resources
anthropic-beta: managed-agents-2026-04-01
```

The method in Python and TypeScript is `client.beta.sessions.resources.add`, and in Go it is `client.Beta.Sessions.Resources.Add`. The spreadsheet goes in as a `file` resource. Two limits apply: `memory_store` resources attach only when the session is created, and self-hosted environments reject `file` and `github_repository` resources.